# The life of a memory store, as seen through Claude Managed Agents webhooks

In Claude Managed Agents (beta), a memory store contains memories and their memory versions. Webhooks report on the store as a whole, through three event types. The table follows one store from start to finish.

| Action | Webhook emitted |
| --- | --- |
| You create the store | `memory_store.created` |
| A memory or memory version changes | None |
| An Anthropic-operated process clones the store | `memory_store.created`, for the clone |
| You archive the store | `memory_store.archived` |
| You archive it a second time | None |
| You delete the archived store | `memory_store.deleted` |

Deletion cascades to the store's memories and memory versions, yet no per-memory events follow. The lone `memory_store.deleted` event is the signal for all of it. Nothing remains to fetch afterwards, so the event itself is final.

The table's order is the order of actions, which isn't a promise about arrival. A `.deleted` event can reach you before the `.archived` event for the same resource, just as `session.status_idled` can overtake a `session.outcome_evaluation_ended` produced earlier. Where the resource still exists, fetch it and base your state on that. An event can also arrive twice; the top-level `event.id` is unique per event rather than per delivery, so drop any value you have already processed.

Store events share the structure of every other event, shown here for a session:

```json
{"type": "event", "id": "whe_...", "created_at": "2026-03-18T14:05:22Z",
 "data": {"type": "session.status_idled", "id": "sesn_...",
          "organization_id": "...", "workspace_id": "..."}}
```

Switch on `data.type`. The time of occurrence is `created_at` (`createdAt` in Java and PHP, `CreatedAt` in C# and Go), whereas the `webhook-timestamp` header times only the delivery attempt.